**What prompt caching does on Claude Platform**

Prompt caching lets the Claude API resume from a prefix of a prompt instead of processing that prefix again. A prefix is the opening portion of a request, and a cache breakpoint is the point where the cached portion ends. For repetitive tasks, or prompts whose elements stay consistent from call to call, resuming this way cuts both processing time and cost significantly.

Each request with caching enabled goes through a simple check. The system looks for the prompt prefix, up to the breakpoint, among the entries cached by recent queries. When a match exists, the cached version is used. When none exists, the whole prompt is processed, and the prefix is written to the cache once the response starts.

The prefix is assembled in a fixed order: `tools` come first, then `system`, then `messages`. It extends up to and including the block designated with `cache_control`. A breakpoint placed inside `messages` therefore covers the tool definitions and the system prompt that precede it as well.

Four kinds of workload gain the most from the feature:

* prompts that carry many examples
* prompts with a large amount of context or background information
* repetitive tasks that run under consistent instructions
* long conversations with many turns

What these share is a substantial stretch of content at the front of the request that is sent again and again, which is the part that the cache lookup can find and reuse.